A Safety Case is what automated safety monitoring in Anthropic's Enterprise Frontier Safeguards (EFS) creates for review when it finds a risk. Customers who manage the storage can access cases from their cloud storage. The company building on Claude can read them through an API (where supported) or, if it manages the storage, from its own cloud storage. Safety Cases can also be integrated with security information and event management systems. Only the team that manages the storage can access flagged inputs and outputs, and no one at Anthropic or the cloud provider sees inputs and outputs.